Sonnet 5.6, Anthropic's `claude-sonnet-5-6` model, is designed for coding, agent, and enterprise workloads whose scope is well defined. On the coding side, typical uses are bug fixes and targeted code generation. Other typical uses are data analysis, content creation, and visual understanding. For agents, Claude Sonnet 5.6 is commonly applied to agentic tool use.